**Limiting a Claude Tag network rule to certain HTTP methods**

To keep `POST` and `DELETE` out of a Claude Tag Bundle Domain (a network rule of a Bundle), list the wanted methods explicitly, because a null value takes in all methods, those two among them. Seven strings are available: `"GET"`, `"HEAD"`, `"POST"`, `"PUT"`, `"PATCH"`, `"DELETE"`, and `"OPTIONS"`. The body below covers every method:

```json
{"match": {"methods": null}}
```

The field in question is `match.methods` of Update Bundle Domain, a beta endpoint of the Claude API.